Tomás is drawing a data-flow map for his architecture team. His company uses Claude Desktop on third-party (3P) with Microsoft Foundry, and he has turned off crash reports, analytics, updates, and every other switchable connection to Anthropic. His draft shows no conversation text reaching Anthropic's systems.

The draft is wrong. Keys such as `disableEssentialTelemetry` and `disableAutoUpdates` govern the app's own connections and don't change how the inference provider handles conversations. On Microsoft Foundry, the Claude models behind the endpoint run in an Anthropic-operated service, so conversation content reaches Anthropic-operated infrastructure whichever connections are off.

The same holds for three other providers: the Claude API, Claude Platform on AWS, and Claude Models on Google Cloud (Anthropic managed). Tomás should add an arrow for conversation content to Anthropic-operated infrastructure. For Google Cloud's Agent Platform and Amazon Bedrock, the cloud provider governs data handling.